**Which Compliance API activity types show changes to our CMEK keys?**

Four activity types in the Compliance API activity feed (`GET /v1/compliance/activities`) cover CMEK external key configs: `org_external_key_created`, `org_external_key_updated`, `org_external_key_validated` and `org_external_key_deleted`. All four include an `external_key_id` string holding the tagged ID of the external key config, so you can use that value to group the events for one config. To fetch only these types, pass them in the `activity_types[]` query parameter, which cannot be combined with `exclude_activity_types[]`:

```
GET /v1/compliance/activities?activity_types[]=org_external_key_created&activity_types[]=org_external_key_updated&activity_types[]=org_external_key_validated&activity_types[]=org_external_key_deleted
```

Keep paging until `has_more` is `false`, because a page can hold fewer than `limit` activities while more remain.